The Fixed Income Analytics (YieldBook) category, placeholder `~~yieldbook`, holds four tools on LSEG's LFA MCP Server. `yieldbook_bond_reference` gives security type, sector, ratings, coupon, maturity and issuer. `yieldbook_cashflow` projects future coupon and principal payment schedules. `yieldbook_scenario` shows price and yield under parallel rate shifts. `fixed_income_risk_analytics` returns OAS (option-adjusted spread), effective duration, key rate durations and convexity.